**Q: What comes inside the Zapier for Home Services plugin?**

The Claude marketplace listing for Zapier for Home Services shows six named components under "What's included":

- `appointment-reminders` texts customers before a visit.
- `estimate-follow-up` chases quotes and estimates that customers haven't approved.
- `google-reviews` sends customers a review link when a job is marked complete.
- `home-services-setup` sets up Zapier for the business.
- `job-lookup` finds customers, jobs, quotes, estimates and invoices.
- `new-lead-intake` captures new leads and texts them back.

A seventh item, `SessionStart`, is listed separately from those six, and it runs when a session starts.